A backend developer named Tomás has been told that his company's new AI feature should go through its existing Google Cloud account. He wonders whether Claude is reachable that way at all, or whether he has to pick another model. Claude models can be set up and configured through Google Cloud's Agent Platform, so his company's cloud choice does not rule Claude out. To learn the setup, Tomás can take the Claude Academy course "Claude on Google Cloud", which teaches how to set up and configure Claude models on that platform. He will need a Google Cloud account with Agent Platform access to follow along, plus a Claude API key for the course's Model Context Protocol project.